**A custom install leaves a port exposed**

An energy company runs its maintenance-report agent's server under a service manager on a bare machine, using neither containers nor Kubernetes. After adding the proxy for outbound sandbox traffic, a port scan shows 8410 open to the office network.

That port is the listener that the self-hosted Claude Managed Agents server opens for the egress gateway, the optional proxy between sandboxes and the internet. Once turned on, it defaults to port 8410 on every interface.

The listener asks for the gateway's key, but two properties still call for tight access: it speaks plain HTTP, and its answers carry stored credential values.

The Compose stack and the server Helm chart let only the gateway reach this listener. Anyone running the server another way must add the same restriction. Since the company uses neither stack, it has to block port 8410 from everything except the gateway.